When clever wording competes with wording that is specific and legible to new users, the specific and legible version always wins. A related rule says that interface text should explain plainly what a thing is or does and should not try to sell it. Both rules for Claude's copywriting come from the frontend-design skill in the Frontend Design plugin, which Anthropic keeps in its claude-plugins-official repository.